**Guarding a side effect behind the end of the stream**

An order, an email or a database write should not fire on arguments that may have been cut short. When a Claude API response with strict tools (`strict: true`) is streamed, the last call might be incomplete after an `error` event or after any stop reason other than the tool one. Keep the calls queued until two signals are confirmed: the stream finished with `message_stop`, and the stop reason reads `tool_use`.